**Which session 404s in the Claude Compliance API are worth trying again later?**

Two of them concern availability, not deletion. The first affects local sessions, which run on users' machines. While those endpoints are unavailable to your parent organization, every local session call, the list included, returns 404 with this message:

```text
Local sessions are not available.
```

The session ID plays no part in it and the condition can be temporary, so keep your queued IDs.

The second affects remote sessions, which run in the cloud. A session in the `pending` state is still being provisioned and has no transcript yet, so its messages endpoint returns 404 until the session starts.